**Q: I've just started managing our Anthropic organization with Terraform. Is there a way to pull in the list of people who belong to it?**

Yes. The Anthropic Terraform provider, which is in public beta and lives in the GitHub repository anthropics/terraform-provider-anthropic, has a data source called `anthropic_organization_users`. It returns the users of your Anthropic organization in `items`, a read-only attributes list.

```hcl
data "anthropic_organization_users" "all" {}
```

The block can stay empty, because every argument of this data source is optional. `terraform init` installs the provider from the Terraform Registry for any configuration that uses `source = "anthropics/anthropic"`, the only official source address. Since the provider is beta pre-release software, Anthropic warns that breaking changes may require updates to your configuration.